**Can a delegated agent read what another agent saved to disk?**

In Claude Managed Agents (beta), it can, provided both agents belong to the same session. Picture a lead agent that asks a helper to extract tables from a batch of reports and save them as CSV files. The lead can open those files afterward, because a single container and a single filesystem serve every agent involved. This arrangement, in which one agent delegates to others without leaving the session, is a multiagent session, and the delegating agent is called the coordinator.